Priya leads a small team whose Claude agent researches supplier prices. She has one sprint to reduce request sizes and three options on the whiteboard: tool search, context editing (in beta) and programmatic tool calling. She has to pick the order.

The right starting point is the feature that matches where the agent's tokens go. If the agent has 10 or more tools and most aren't needed in every request, tool search comes first. If long tasks fill up with tool results that Claude no longer needs, context editing comes first. If the agent calls tools many times and a simple rule could decide which results to keep, programmatic tool calling comes first.

Priya's agent has only six tools, but it reads price sheets one after another and never returns to old ones. She starts with context editing and can add the other features afterward if they also fit.